**Our Claude API calls from a PHP queue worker fail now and then. Which exception should I catch if I want to tag each failure by kind in our logs?**

Catch `\Anthropic\Core\Exceptions\APIStatusException`. Anthropic's PHP SDK gives this exception a `->type` property that exists for programmatic classification, so the worker can record what kind of error the API returned:

```php
try {
    $message = $client->messages->create(
        model: 'claude-opus-5-6',
        maxTokens: 16000,
        messages: [['role' => 'user', 'content' => $jobText]],
    );
} catch (\Anthropic\Core\Exceptions\APIStatusException $e) {
    echo $e->type?->value;
}
```

The printed value is an error-type string such as `"rate_limit_error"` or `"overloaded_error"`. Use it as the log tag, or branch on it when different failures need different handling.